The `types`, `order`, and `limit` parameters for listing a session's events in Claude Managed Agents (beta) can reveal why the session went idle. Set `types` to `session.status_idle`, `order` to `desc`, and `limit` to `1`. The names vary by client: curl uses `types[]` for the filter, and the C# and Go SDKs use `Types`, `Order`, and `Limit`. The CLI flags with these values are:

```
--type session.status_idle --order desc --max-items 1
```